Appraising a vintage watch takes two steps in one dealer's assistant: look up recent sale prices online, then compute a fair range. The developer lets shop owners choose the Claude model, and he has been learning by trial and error which choices can do both steps.

The Models API on Claude Platform, which describes the available models, can answer this before any appraisal runs. On October 6, 2026, both of its endpoints began returning `capabilities.server_tools`:

```
GET /v1/models
GET /v1/models/{model_id}
```

For each model, the field reported whether the web search tool and the code execution tool are accepted. The assistant can read it from the list endpoint and offer only models that accept both. For code execution, the value to check is `capabilities.server_tools.code_execution`. The similarly named top-level `capabilities.code_execution` reports something else: whether code can call the request's other tools.